# Troubleshooting: List RBAC Roles returns HTTP 400

**Symptom.** A call to the Claude API's `GET /v1/organizations/rbac_roles`, which lists an organization's RBAC (role-based access control) Roles, fails with status 400 and returns no list of roles.

**First step.** Look in the response body at `error.details.error_code`. This endpoint has two error codes of its own, and both use status 400, so the HTTP status cannot distinguish them. The value in that nested field can.

**If the code is `organization_type_not_supported`.** The endpoint does not support the type of the organization making the request. The RBAC Roles API is offered to Claude Enterprise organizations and to no other type. Confirm which organization the request was made for and whether it is a Claude Enterprise organization. The code concerns the organization, so adjusting the query parameters does not address it.

**If the code is `parent_organization_required`.** The endpoint serves only organizations that sit under a parent organization, and the calling organization has no parent. This is a different condition from the organization's type: the first code is about what kind of organization is calling, and this one is about whether it belongs to a parent.

**If neither code appears.** List RBAC Roles, like any method in the Claude API, can also return the general HTTP errors. A failure without one of the two codes above should be handled as one of those, and it should not be reported to the user as a problem with the organization's type or parent.